**Continue with Claude** starts connector sign-up in Sign in with Claude (beta). A dialog box in Claude offers it when someone adds a connector from its listing or from a suggestion in a chat. The connector's authorization server, which handles the connector's login, signs the person in with Claude and creates their account. The person then returns to Claude with the connector connected. For any listing, the dialog box stays off until the developer asks Anthropic to turn it on.